**Joint visualization in the scArches guide**

"Joint Visualization" is the recipe for viewing reference and query cells together in the scArches (single-cell architecture surgery) guide of the scvi-tools skill in Anthropic's bio-research plugin. Each model's latent representation is stored in `obsm["X_scVI"]`, cells are tagged in `obs["source"]`, and one UMAP is computed on the concatenated data. Three side-by-side panels are then colored by `source`, `cell_type` and `batch`.

```python
adata_ref.obsm["X_scVI"] = reference_model.get_latent_representation()
adata_query.obsm["X_scVI"] = query_model.get_latent_representation()

adata_ref.obs["source"] = "reference"
adata_query.obs["source"] = "query"
adata_combined = sc.concat([adata_ref, adata_query])

sc.pp.neighbors(adata_combined, use_rep="X_scVI")
sc.tl.umap(adata_combined)
```